Some agent work repeats on a timetable, such as a report produced each morning. Claude Managed Agents, a beta API, handles this by starting a session at each firing of a cron schedule, so ten firings that succeed yield ten sessions. The feature that does this is the scheduled deployment, and an ID beginning with `depl_` identifies one.